**`com.anthropic.helpers.MessageAccumulator` at a glance**

`com.anthropic.helpers.MessageAccumulator` records the events of a streamed Claude response while your Java code processes them. After the stream, it supplies a `Message` similar to what the non-streaming API would have returned. In the Anthropic Java SDK you create it, feed it every event, and read the result at the end.

```java
MessageAccumulator messageAccumulator = MessageAccumulator.create();

try (StreamResponse<RawMessageStreamEvent> streamResponse =
         client.messages().createStreaming(params)) {
    streamResponse.stream()
        .peek(messageAccumulator::accumulate)
        .forEach(event -> IO.println(event));
}

Message message = messageAccumulator.message();
```

When the object to build is a `BetaMessage`, `BetaMessageAccumulator` works in the same manner.